**How to build a simple slash command in stages**

The command-development skill in Anthropic's plugin-dev plugin gives seven tips for writing simple Claude Code slash commands, which are Markdown files of instructions for Claude. The steps below apply those tips, using two of the skill's patterns as material.

1. Start basic. Give the command a single responsibility and a clear purpose.
2. Choose a descriptive name that indicates that purpose.
3. Begin without frontmatter, the optional YAML block at the top of the file, and add complexity gradually. The skill's file comparison template is one line with no frontmatter. It references two positional arguments as files with the @ syntax and is meant for diff analysis and migration planning:

```markdown
Compare @$1 with @$2...
```

4. Document the arguments. The skill says to always use `argument-hint`, so a command that takes two files would gain a line such as `argument-hint: [file1] [file2]`.
5. Test incrementally, verifying that each feature works. The context gathering pattern, intended for informed decision making, has several features to check: a tool list in `allowed-tools`, bash output embedded with the exclamation mark and backtick syntax, and @ file references. The output and the references come before the analysis instruction:

```markdown
---
allowed-tools: Bash(git:*), Read
---

Context: !`git status`
Files: @file1 @file2

Analyze...
```

6. Provide examples by showing usage in comments.
7. Handle errors. Consider the cases in which an argument or a file is missing.